**The `*_overlay` tables in `corpus.duckdb`**

The `*_overlay` tables in `corpus.duckdb` hold a payer's own exclusion and credentialing rows for the fraud-detection skill in Anthropic's anthropics/healthcare repository. At `buildContext()` time they are merged onto `ctx.leie` and `ctx.revoked`, matching `leie` and `revoked_providers`, which are identity-keyed by NPI. `source-row.js` takes D3 and D10 rows from these merged Maps, not from the public `reference.duckdb`, so payer-supplied rows resolve alongside the OIG and CMS lists. Code-keyed tables (mue, ptp, pfs, aoc, coverage) use real HCPCS/ICD-10 codes and pull straight from DuckDB.